Some steps in Claude Code should happen deterministically at fixed moments. You might want context loaded dynamically on every start, which fits the `SessionStart` event. A log of each bash command that the model runs fits `PreToolUse`. Formatting code automatically after a Write or Edit, to avoid CI failures, fits `PostToolUse`. The mechanism that runs your logic at these lifecycle points is called a hook, and you can ask Claude to add one for you.